"How people are using Claude Cowork," Anthropic's usage study, covered three recent complete weeks, May 11–31, 2026, instead of a longer span. Anthropic explained that the category shares shifted around May 11, and that the shift looked consistent with a change in its labeling pipeline (the automated process that assigns categories to sessions) rather than with a change in user behavior. It said the reported shares were computed entirely after that change and are correct under either explanation.